**Reference material for Claude Opus 5.5: what lives where**

Claude Opus 5.5 (model ID `claude-opus-5-5` on the Claude API) is a legacy model, released on September 22, 2026. Several kinds of reference information about it are published on separate pages, and each answers a different kind of question.

Two of these pages describe the model itself. The system card, hosted on Anthropic's main website at https://www.anthropic.com/claude-opus-5-5-system-card, records the safety evaluations and deployment decisions for Claude Opus 5.5. The system prompt page, part of the Claude Platform release notes, shows the system prompt that Claude Opus 5.5 uses on claude.ai and in the Claude apps. Its address is https://platform.claude.com/docs/en/release-notes/system-prompts/claude-opus-5-5. The two names sound alike, but one is a report on evaluation and deployment, and the other is a prompt used in Anthropic's own apps.

A third page is broader than one model. "Model deprecations", at https://platform.claude.com/docs/en/about-claude/model-deprecations, gives the lifecycle status and retirement commitments for every Claude model. For Claude Opus 5.5, the status is Active (legacy), and retirement comes not sooner than September 22, 2027. The model is still available, although Anthropic suggests considering a migration to Claude Opus 5.6, the current Opus model.

A reader who wants to know how Claude Opus 5.5 was assessed for safety therefore opens the system card. Someone curious about its prompt on claude.ai opens the release notes, and anyone asking how long the model will remain available opens the deprecations page.